# Lab exercise: build a typed request for Claude Opus 5.6 in Java

In this exercise you construct a structured outputs request with the Claude Java SDK, so that Claude's JSON reply maps onto a Java class, and you learn what the optional validation argument does.

**Step 1. Declare the output class.** Use a top-level class or a `static` nested class. A non-static inner class fails because Jackson Databind (`com.fasterxml.jackson.databind`), the library the SDK deserializes with, cannot instantiate one.

**Step 2. Learn the two checks.** Only part of JSON Schema is supported, and the SDK derives a schema from your class to fit that subset. Calling `outputConfig(Class<T>)` validates the derived schema locally, with no request sent. The API validates it remotely on receipt.

**Step 3. Build the request with the local check turned off.**

```java
import com.anthropic.core.JsonSchemaLocalValidation;
// ...

static class BookList {
    public List<String> books;
}

void main() {
    StructuredMessageCreateParams<BookList> createParams = MessageCreateParams.builder()
        .model(Model.CLAUDE_OPUS_5_6)
        .maxTokens(2048)
        .outputConfig(BookList.class, JsonSchemaLocalValidation.NO)
        .addUserMessage("List some famous late twentieth century novels.")
        .build();
}
```

The builder begins at `MessageCreateParams.builder()`, and the result is typed as `StructuredMessageCreateParams<BookList>`.

**Check your understanding.** When is `JsonSchemaLocalValidation.NO` appropriate? It is meant for compatibility issues: an outdated SDK version might locally reject a schema that the API's remote validation would accept. Does it switch off all validation? No. It disables the local check only, and the API still examines the schema.